**Before we commit to Rust for a Claude project, which conveniences would we have to live without?**

Anthropic's Rust SDK, which is in beta, lacks three helpers: a tool runner, refusal fallback middleware and MCP helpers. Each has a substitute.

With no tool runner (the helper that drives the tool-use loop for you), your team writes that loop by hand. With no MCP helpers, you have two routes to an MCP server's tools: go through the MCP connector, or declare the server's tools as though they were your own. For refusals, server-side `fallbacks` takes the place of the middleware, and on a platform that lacks it your code retries on the fallback model.